**Q: A colleague told me the single agent loop kit's position is that every subagent should be folded into the main agent. Is that true? Ours do parallel research and I'd hate to lose them.**

Your colleague is mistaken. The single agent loop kit (GitHub repository anthropics/single-agent-loop-kit) does not assume that a single loop always wins. Its README names three good reasons to keep a subagent: parallel research across fresh contexts, independent verification, and work that reads far more than the main agent needs afterwards. A system whose subagents earn their own context in these ways does not need the kit. The README also says that the audit, the first step, which gives each subagent a verdict of fold, merge, call as a tool, or keep, will tell you so.